A workflow run, part of dynamic workflows in Claude Managed Agents (beta), handles work with many pieces better than a roster of spawned subagents. A lead agent's `system` prompt can say when to start one. An engineering lead, for instance, is given this line: "When the change touches more files than three reviewers can cover, start a workflow run that gives each file to a Concurrency reviewer instead." The reviewer agent is listed for runs in the lead's `multiagent_20261001` config, shown in Python with `reviewer` as that agent:

```python
"workflows": {"type": "enabled", "predefined_agents": [reviewer.id],
              "inline_agents": {"type": "disabled"}}
```